Secret substitution for a Claude Managed Agents `environment_variable` vault credential runs in one direction. The sandbox holds an opaque placeholder, and Anthropic swaps in the real value as a request leaves. Nothing comparable happens on the way back. If a client in the sandbox trades the secret for a session token, as an OAuth client-credentials grant does, the token lands in the sandbox unredacted. Perform that exchange in your own application and store the token it returns in the vault instead.